**Briefing: Anthropic's On-Call Kit and its INC-2037 fixture**

The GitHub repository anthropics/oncall-kit holds the On-Call Kit, which puts Claude in a team's incident channel. Its README describes a loop: when an alert fires, Claude investigates and posts a first-pass diagnosis with a link behind every claim, a human decides what to do, and Claude then watches the fix land and writes down what was learned. The kit accompanies a blog post on building a CI on-call with Claude, at https://claude.com/blog/ai-ci-cd-on-call, and it includes playbooks, templates and a guided setup that drafts those playbooks from a team's own incident history.

A notice in the README limits what users should expect: "Reference implementation. Not maintained and not accepting contributions."

Among the repository's files is a test fixture at `test-fixtures/corpus/postmortems/PM-INC-2037.md`. A postmortem is a write-up of an incident after it is over, and this one is a short sample. Its heading reads "Postmortem: INC-2037 canary skipped (FICTIONAL)". In the invented story, a pipeline bug skipped the canary and a bad build went wide; the gate was fixed and a canary-required check was added, with Kai as owner and release-eng as reviewer.

None of that happened. The incident, the person named Kai and the review are made-up sample data, and the label in the heading says so explicitly. INC-2037 should therefore not be cited as a real event at Anthropic or anywhere else. The file carries the same header comments as the README: a 2026 Anthropic PBC copyright line and the SPDX license identifier Apache-2.0.